**Q: I've heard that Anthropic's PHP SDK is mostly machine-generated, so any fix I write by hand gets wiped the next time the generator runs. Is that right?**

Half of it is. Most of the Anthropic SDK for PHP (the GitHub repository anthropics/anthropic-sdk-php) is indeed generated code. Your hand-written changes are not thrown away, though: the project's CONTRIBUTING.md says that modifications to code will be persisted between generations.

The catch is a different one. A manual patch may result in merge conflicts with changes that come from the generator. If you edit generated code in anthropic-sdk-php, expect the edit to survive regeneration, and be aware that it may conflict with later generator output.